**Host is repaired, session still isn't moving**

*My Managed Agents session on a self-hosted environment went `idle` with `requires_action` moments after a worker claimed it, with no error event. The worker log showed a memory directory problem, which I've since corrected. How do I kick it off again?*

Send the session a `user.interrupt` event. That puts the work back in the queue, and whichever claim comes next attempts the mount again.

Your reading of the symptom is right: `idle`, `requires_action` and no error event shortly after a claim indicate that the worker failed the work item on a memory store mount error, such as a leftover directory or an unwritable `/mnt/memory`. The order matters. Fix the host first, then interrupt.